# Timeline of a Lost Customer and a Win-Back

The review-reputation skill in Anthropic's Small Business plugin (GitHub repository anthropics/knowledge-work-plugins) describes churn in its reference file `churn-signals.md`. Its guidance can be arranged in the order that events tend to occur.

**First: order behavior shifts.** The skill holds that behavior leads reviews by weeks, so it reads Shopify order patterns as early sentiment. Catching them at this stage is, in its words, "the only chance to fix something before it becomes public." Three refunds on the same SKU point to a problem with that product rather than to three separate unhappy people.

**A week or two later: contacts arrive.** Partial or split shipments generate "where is the rest of my order" messages after that delay.

**Then: silence.** Most customers, the skill says, do not complain before leaving. They simply stop ordering, which is why locating them is a data job and not a sentiment job.

**Next: a message is drafted.** A win-back, the outreach intended to recover a lapsed customer, is one message written for one person. It refers to something real, such as an item the customer bought, a repair that was made, or the season when their equipment is serviced. The skill rejects generic "we miss you" mail as the kind customers already delete.

**Last: approval and sending.** Claude drafts each win-back for the owner, who approves the wording and any offer it contains, and the messages go out one at a time. The skill warns that sending an offer the owner has not yet agreed to honor "turns a churn problem into a refund problem."